Overriding a computer member in a Claude Messages API request starts with its exact name. The click members are `left_click`, `right_click`, `middle_click`, `double_click` and `triple_click`. Other pointer members are `left_click_drag`, `left_mouse_down`, `left_mouse_up`, `mouse_move`, `cursor_position` and `scroll`. Keyboard members are `type`, `key` and `hold_key`, and the remaining three are `screenshot`, `zoom` and `wait`. These names serve as keys in `configs` on the computer toolset, the `tools` entry of type `computer_toolset_20260801`.